With three credentials freshly copied from her Zoom app's settings, a data analyst at a shipping firm wants to check from a terminal that they work before she writes any real code. For a Server-to-Server OAuth app, the test is one POST request that returns an access token. The Zoom plugin's authentication-flows guide, in Anthropic's knowledge-work-plugins repository, shows it:

```bash
curl -X POST "https://zoom.us/oauth/token" \
  -H "Authorization: Basic $(echo -n 'CLIENT_ID:CLIENT_SECRET' | base64)" \
  -H "Content-Type: application/x-www-form-urlencoded" \
  -d "grant_type=account_credentials&account_id=ACCOUNT_ID"
```

Each credential has its place. The Client ID and Client Secret are joined with a colon, base64-encoded and sent after `Basic` in the `Authorization` header. The Account ID goes in the form-encoded body as `account_id`, next to `grant_type=account_credentials`. She replaces the three uppercase placeholders with her own values and runs the command.